**The `max_budget_usd` option**

`max_budget_usd` is an option in the Python Claude Agent SDK that sets a maximum spending limit, expressed in US dollars, for SDK sessions. Version 0.1.6 added it. When the budget is exceeded, the session terminates automatically, which helps prevent unexpected costs.